Manufacturers upload equipment specs to a service that writes maintenance manuals. It runs on Claude Platform on AWS, and some manuals need more output than a single request allows. The engineer was planning to try a Claude Mythos model for these jobs.

Resumable Messages handle the length problem: a response pauses with a resumption token and finishes in a later request as the same assistant turn. On Claude Platform on AWS the feature is in beta for the Messages API, and no Claude Mythos model is listed for it. The engineer can choose from:

- Claude Opus 5.6, Claude Opus 5.5, Claude Opus 5, Claude Opus 4.8
- Claude Fable 5.2, Claude Fable 5.1, Claude Fable 5
- Claude Sonnet 5.6, Claude Sonnet 5.5, Claude Sonnet 5
- Claude Haiku 5.5

To turn it on, the first request carries the `anthropic-beta` header `resumption-2026-10-08` and `resumption` of type `enabled`.